**Is that limit really $2,500?**

Sofia reviews spending limits for a small startup. A developer sends her the JSON for an automated reporting agent, and she sees the figure 2500 next to USD. That looks about a hundred times larger than what the team agreed.

She is looking at the `budget` object of a deployment, a configured instance of an agent in the Claude API's Managed Agents beta. Anthropic's example response for `GET /v1/deployments/{deployment_id}` shows this shape:

```json
{
  "type": "limit",
  "max_list_cost": {
    "amount": "2500",
    "currency": "USD"
  }
}
```

The `amount` in a Managed Agents budget is in cents, so `"2500"` is $25 and `"500"` is $5. It is also a string, not a number. A script that displays the limit in dollars has to convert the string to a number and divide by 100.